**Q: Chatbot backend, only sends prompts to Claude via Google Cloud. Smallest built-in role?**

`roles/claude.user` (Claude User). On Claude Models on Google Cloud (Anthropic managed), a prompt goes to `POST /v1/messages`, and that route is authorized by the IAM permission `messages.create`. Two of the three predefined roles contain it: Claude User and Claude Admin (`roles/claude.admin`). The narrowest role, `roles/claude.viewer`, has only `get` and `list` permissions on workspace resources and can't send messages, so a backend holding it gets an HTTP 403 from Google Cloud. Admin works too, but it adds permissions checked on your Anthropic organization that sending a message doesn't need. Claude User also brings every other workspace-resource permission, including file uploads and batch creation.